A prompt asking Claude to build a tracker from Gmail should state two things: the information to pull from the inbox and the output to create. For a conference, the information might be each speaker's name and company, confirmed session topic, time preference, A/V needs, travel arrangements, and whether a bio and headshot have arrived. The output might be a spreadsheet tracker. The Gmail integration must be enabled for the search to work.